**My understanding is that the Slack plugin for Claude Cowork is read-only: it summarizes channels but can't help write anything for Slack. True?**

No, writing is part of what it does. The key capabilities of the Slack plugin in the claude.com marketplace include composing and editing messages to be sent to Slack, along with drafting announcements and standups. You are right that summarizing is there too: the plugin generates channel summaries and digests, and it surfaces discussions. Those cover the reading side, while announcements, standups and message composition cover the writing side. Treating it as a summarizer alone would miss the drafting, composing and editing work that the plugin's listing names among its key capabilities.